To learn when a Bundle was attached to a Slack channel or workspace, a Terraform configuration reads `created_at`, a String. Four other values come back alongside it, also as Strings: the attachment's `id`, the `slack_channel_id`, the `slack_workspace_id` and the `type` of target. None of the five can be set, because together they form the Read-Only part of the schema for the `anthropic_beta_claude_tag_bundle_target` data source in the Anthropic Terraform provider (`anthropics/anthropic`).

```hcl
data.anthropic_beta_claude_tag_bundle_target.example.created_at
```